Jun runs the build platform at a logistics company. The team already has hardened images, CI runners, and network rules, and Jun wants to add Claude Code to that system rather than adopt an editor-managed environment.

A custom container is the matching option. Claude Code can run in any Docker or OCI container image, with the organization's own network policies, mounted volumes, and seccomp profiles. This is the most common path for organizations that have existing container infrastructure or CI runners. Setup effort is medium to high. Because the whole Claude Code process runs inside the container, its file tools, MCP servers, and hooks are restricted along with shell commands. The container does not change what goes to the model: prompts and the files Claude reads are still sent to the Anthropic API or the configured provider.